Sometimes a Managed Agents session has to name a particular agent version, use certain vaults, or mount a memory store. None of that is mandatory, since only the agent's `id` and the `environment_id` are needed. When a session does call for these extras and you manage the agent with the Anthropic Terraform provider, add outputs for them to the configuration. The agent version is named as `version`, the vaults as `vault_ids`, and the memory stores to mount as `resources`.